Stiff or uneven replies in Japanese or Arabic can be addressed by changing what the application tells Claude. One language-specific step is to ask for "idiomatic speech as if it were a native speaker," which is meant to enhance fluency. Beyond steps like this, methods that improve prompts in general also raise output quality in multilingual applications, and multilingual support is present on all Claude models. Those broadly applicable methods are the techniques of prompt engineering, the practice of crafting effective instructions for Claude.